**How would I know if an upgrade means rotating keys?**

*Question:* We're jumping several releases of self-hosted Claude Managed Agents. I've gone through the main breaking changes, but I worry about smaller things, especially security fixes. Where are those recorded?

*Answer:* Open `CHANGELOG.md` in the new archive and read the entry for each release later than the one you run. It covers the less common changes, and while reading you should watch for security fixes that call for replacing keys. Make sure it's the new archive's copy that you read. One caution applies: use the changelog to learn what changed, but don't follow it for the upgrade steps themselves. Anthropic's documented upgrade procedure for self-hosted Claude Managed Agents is the one to use in place of the changelog's.